**Q: A Claude Code session is stuck on a deferred tool call and the tool is gone (`tool_deferred_unavailable`). How do I get unstuck?**

A deferred call is one that a `PreToolUse` hook paused with `"defer"`. You can run it or drop it.

To run it, make the tool available again, for example by reconnecting its MCP server, and resume the session.

To drop it so it never runs, resume with a prompt and set the environment variable `CLAUDE_CODE_DROP_UNAVAILABLE_DEFERRED_TOOL` to `1`:

```bash
CLAUDE_CODE_DROP_UNAVAILABLE_DEFERRED_TOOL=1 claude -p --resume <session-id> "Continue without that tool"
```

Claude then receives an error as the result of the dropped call and answers your prompt. On later resumes, no call is pending.